**The Tool Use Cycle with Claude on Amazon Bedrock**

Tool use lets Claude, called through Amazon Bedrock, rely on code that a developer runs on their own server. A tool is a function described to Claude by a tool schema. The cycle has four stages: Claude requests a tool, the developer's server executes it, the server returns the results, and Claude incorporates that information into its final response to the user.

Each stage leaves a trace in the message history, and a complete conversation always reads in the same order:

1. The user's question
2. The assistant's tool request
3. The tool results
4. The final assistant response

The step that closes the loop happens after the tools have run. The server gathers every tool result part it produced, packages them into a user message, and sends Claude the entire conversation history together with the tool schemas it supplied originally. Claude then has what it needs to write a complete answer.

The Python example in Claude Academy's Amazon Bedrock course shows why such a loop is useful. A user asks "What time is it?" Claude has no access to real-time information such as the exact current time, so it requests a tool named `get_current_datetime`. The server runs the tool, which returns "2025-04-03 12:54:00", and reports that output with the status "success". On receiving the result, Claude replied in natural language: "The current date and time is 2025-04-03, 12:54:00." The tool supplied the live value, and Claude worked it into a sentence for the user.